**Q: Can the approval callback in the Anthropic TypeScript SDK browser toolset tell when a click is about to buy something?**

It cannot. The `confirm` option of `browser_toolset_20260801` is asked before every call, but it sees only the member tool's name, its input and the tab's URL. It does not see what a click does, so you gate by member and by site.

Ask a person for `javascript_exec` and `file_upload` everywhere. On sites where purchases, messages or accepting terms can happen, also ask for clicks, `type`, `key` and `form_input`. Only a return value of `true` approves the call, so return `true` for the members you don't gate. Remember that `ctx.tabURL` comes from the driver's last report, and the page may have moved since.